To judge how much a contract limits each party's liability, a reviewer needs the size of the cap, its basis and its exceptions. A cap may be a fixed dollar figure, a multiple of fees or absent altogether; it may apply per-claim, per-year or in aggregate, mutually or unevenly, with certain liabilities carved out. Separately, consequential, indirect, special or punitive damages may be excluded, mutually or not, and the consequential damages exclusion can have its own carveouts. Claude is told to check all of these points by `/review-contract`, a skill in the legal plugin of Anthropic's knowledge-work-plugins repository.